Two bugs sit on the desk of Léa, a release manager. One was fixed by a known commit, and the other is harmless noise she wants silenced for an hour. The `sentry-api` skill reference in Anthropic's claude-tag-plugins repository lists the options for `statusDetails`, an object sent alongside `status` in the body of Sentry's `PUT /api/0/organizations/{org}/issues/{issue_id}/`.

Resolving has three options:

```
{"inRelease":"ver"}
{"inNextRelease":true}
{"inCommit":{"repository":"o/r","commit":"sha"}}
```

Ignoring has five: `ignoreDuration` in minutes, `ignoreCount`, `ignoreWindow` in minutes, `ignoreUserCount`, and `ignoreUserWindow` in minutes. The two count options take a number.

Léa ties the first bug to its commit and mutes the second for 60 minutes, with one request for each issue:

```
{"status":"resolved","statusDetails":{"inCommit":{"repository":"o/r","commit":"sha"}}}
{"status":"ignored","statusDetails":{"ignoreDuration":60}}
```